Holding a working cURL command in one window and an empty Java file in the other, a developer at a climbing-gym chain starts converting JSON keys into camel-case builder methods. He needs a call for the route-setting AI agent that none of his Java examples cover, and a colleague has offered a TypeScript snippet as a second hint.

Neither is a safe basis. For Claude Managed Agents, the Java SDK's bindings should not be extrapolated from cURL shapes or from another language's SDK. That applies to classes, methods, namespaces, fields and behavior alike. Java has its own typed names, such as `BetaLimitedNetworkParams` in `com.anthropic.models.beta.environments`.

When a binding is missing from the common Java examples, the places to confirm it are the Anthropic Java SDK repository and the relevant docs page. He looks the call up there before writing it under `client.beta()`.